**Q: Some of my Claude connector's tools don't need an account at all. Do users still have to log in before they can try anything?**

A: They don't, if you use lazy authentication. It lets a remote MCP server leave some tools open while requiring sign-in for others. People can use the open tools right away, and they sign in only when Claude reaches a tool that needs their account. This sits between the `none` type, where the server has no authentication and serves anyone with its URL, and a setup in which each user signs in to your service through OAuth when they connect.